An end-of-day script in a florist's ordering system keeps a saved list of helper-agent IDs and sends a stop signal to each. Most nights it passes, but sometimes it crashes with a 400 partway through the list.

The saved IDs are thread IDs from a Claude Managed Agents multiagent session (beta), in which every agent has its own thread. A `user.interrupt` whose `session_thread_id` names a thread that has already terminated is rejected with a 400. In Python, this call fails if `old_thread_id` is terminated:

```python
client.beta.sessions.events.send(
    session.id,
    events=[{"type": "user.interrupt", "session_thread_id": old_thread_id}],
)
```

Terminated differs from idle: interrupting a thread idle with `end_turn` or `budget_reached` is simply a no-op. The script should drop terminated threads from its list or handle the 400. To stop everything, one `user.interrupt` without `session_thread_id` covers every non-archived thread, primary included.